# Comparison: five guards against unintended changes in Claude Code 2.1.327

Version 2.1.327 of Claude Code, Anthropic's agentic coding tool, adjusted several actions that remove, overwrite or approve something. They differ in how they protect the user: two ask first, one stops, one explains the consequence, and one changes how keys move through a prompt.

| Action | Kind of guard | Behavior in 2.1.327 |
|---|---|---|
| `ExitWorktree` tool | Asks | Asks before removing a worktree that may hold unsaved work |
| `/install-github-app` | Asks | Requests confirmation before it changes a repository |
| `claude mcp add --scope project` | Stops | Halts instead of overwriting `.mcp.json` when that file lists servers at the top level with no `mcpServers` key |
| Removing a marketplace in `/plugin` | Explains | The question says that its plugins' settings and saved data are deleted |
| Most permission prompts | Changes the keys | Arrow keys stop at No instead of wrapping around |

The `ExitWorktree` guard has defined behavior for cases where no question can be put. In don't-ask mode, or when nobody is there to answer, the removal is refused. Three things can still allow it: an allow rule, auto mode, or bypass permissions mode.

The permission prompt change has a second part for number keys. Typing a number past the last answer moves the selection to No. Both key rules apply to most permission prompts, which is not all of them.